The anonymization pass is a step that the hiring-screener skill in Anthropic's small-business plugin runs before scoring. It removes or sets aside name, contact details, photo, address, graduation dates, school names and any personal detail unrelated to the work. It keeps job titles, employers, tenure lengths, described responsibilities, tools and systems, certifications and stated availability. Scoring runs on the stripped version, and identity comes back only when the ranking is done.